**Proving the longer cache lifetime took effect**

Viktor restarted his company's Claude apps gateway after adding `promptCacheTtl: 1h` to a managed policy, the key that requests a one-hour prompt cache lifetime (TTL) for the main conversation in place of the default five minutes. The gateway booted, but his manager wants evidence before announcing the change.

The confirmation happens from the client side. Viktor signs in to the gateway from Claude Code as a user whom that policy matches, then checks which TTL his cache writes used. He passes `--model` to repeat the check for each model the gateway serves.

Covering every model matters because an upstream that rejects the one-hour TTL fails the request, with no retry at five minutes by the gateway or Claude Code. The key also needs Claude Code v2.1.242 or later on both the gateway server and the clients.